More than 12 separate agentic workflows at the investment bank OffDeal were merged into one agent, which took on nearly all of the firm's AI workloads. That agent draws on over 20 connected data sources and works on every phase of a deal rather than one task. Built on the Claude Agent SDK as a general-purpose agent, it is called Archie, as described in Anthropic's case study of the firm.